Claude Code Action instructs Claude to keep its git work to pushing commits. Claude is told not to merge branches, not to rebase, and not to perform other git operations beyond that. The action's documentation in anthropics/claude-code-action words this limit as an instruction given to Claude and files it under "Perform Branch Operations" in its list of what Claude cannot do.